**When the browser sign-in never returns to Claude Desktop**

Sign-in to a managed MCP server fails if the authorization server refuses the redirect URI or if the user runs out of time. The limit is 30 minutes from Claude Desktop 20.3155.0 onward and 120 seconds in earlier versions, while tests started in the in-app configuration window always get 120 seconds. Verify the redirect URI registered with the identity provider (the default is `http://127.0.0.1:53280/callback`) and try once more. Both causes leave the same trace in `main.log` on the user's device: a callback timeout.